**How the supplier-quote-request skill makes a recommendation**

Claude for Manufacturing, a plugin in the anthropics/claude-plugins-official repository, includes a skill called supplier-quote-request. Its step 13 works under the rule "Recommend, never award." The skill tells Claude to put forward one bid for each quantity break (each quantity at which suppliers were asked to price), or one bid overall, to give the reasons along with what argues against it, and to leave the decision with the buyer.

Six considerations go into the recommendation: price at each break, first-order total (unit price times quantity, plus one-time tooling), lead time against the buyer's first article date, clause exceptions, approval status and single-source exposure. A supplier marked `not_confirmed_approved` may be recommended only when its requalification is named as a condition. If a supplier is missing from the comparison, that gap is stated beside the recommendation.

Each bid also carries a readiness status. "Ready for buyer review" is derived and is never a checklist item of its own. Four prerequisites are judged separately for every bid, each with its evidence. Cost must be comparable, meaning priced per unit at the break, with currency stated and tooling and minimum order quantity (MOQ) known or flagged. The supplier must be approved for this process or have its requalification named. Delivery must be evidenced by a lead time that meets the first article date. Every mandated clause and the spec must be accepted as written.

None of this amounts to a decision. The skill forbids the words *awarded*, *selected*, *chosen* and *placed* for any bid the buyer has not chosen, and it forbids drafting an award notice before that choice. Pursuing a supplier counts as a next step. A selection is recorded only when the buyer says they are going with a bid, with their name.